A cloud administrator at a shipping company works with Claude through AWS credentials. A retired scheduling agent left saved memories behind, and the command she found expects an Anthropic API key that her shell doesn't have.

On Claude Platform on AWS, the beta Delete a Memory Store call goes to a regional AWS host and is signed with AWS SigV4:

```bash
curl https://aws-external-anthropic.$AWS_REGION.api.aws/v1/memory_stores/$MEMORY_STORE_ID \
    -X DELETE \
    -H 'anthropic-version: 2026-10-21' \
    -H 'anthropic-beta: agent-memory-2026-07-22' \
    --aws-sigv4 "aws:amz:$AWS_REGION:aws-external-anthropic" \
    --user "$AWS_ACCESS_KEY_ID:$AWS_SECRET_ACCESS_KEY" \
    -H "x-amz-security-token: $AWS_SESSION_TOKEN" \
    -H "anthropic-workspace-id: $ANTHROPIC_AWS_WORKSPACE_ID"
```

`AWS_REGION` appears in both the host name and the signing string. The access key pair goes in `--user`, while the session token and the workspace ID each have their own header. `MEMORY_STORE_ID` is the store's `memstore_...` ID. She should confirm it before running the command, because the deletion is irreversible and also removes all the store's memories and memory versions.